**Connection order for a Zoom RTMS bot**

Signaling comes first, media second, and reconnection handlers last when the Zoom plugin's example bot attaches to Real-Time Media Streams (RTMS). The media step receives the signaling socket as an argument, so it runs only after the signaling step has resolved. Should either step fail, the error is written to the console and thrown again for the caller to handle. In Anthropic's knowledge-work-plugins repository, this sequence is the `connect()` method of the `ResilientRTMSConnection` class.

```javascript
this.signalingWs = await connectSignalingWithRetry(
    this.rtmsInfo.signalingUrl,
    this.rtmsInfo.sessionKey
);

this.mediaWs = await connectMediaWithRetry(
    this.rtmsInfo.mediaUrl,
    this.signalingWs
);

this.setupReconnectionHandlers();
```